**The `max` effort level on Claude Sonnet 5.6**

`max` is one of the five effort levels that Claude Sonnet 5.6 accepts in `output_config.effort`, and it is the one to try last when comparing levels:

```json
"output_config": { "effort": "max" }
```

Two outcomes explain the ordering. The level can use many more tokens without giving a better result. It can also reach the request's `max_tokens` limit and return no text. That limit is named `maxTokens` in the Java and PHP SDKs and `MaxTokens` in the C# and Go SDKs.